**My SSH session in Claude Desktop opened fine with no sandbox error, but every shell command fails. We're on `refuse`. What happened?**

One explanation is a sandbox that passed the check and failed later. With `sshHostSandboxUnavailable` set to `refuse`, Claude Code on the SSH host checks the sandbox when it starts for a session. If the sandbox passes at that point, the session starts without the card "A required sandbox isn't available". Should the sandbox fail afterwards, each shell command that would run in it fails or is refused.

The repair belongs on the host, so have the host's administrator fix the sandbox.